`thinking.block_binding.prefix_mismatch_behavior` is the Claude API's per-request opt-in to enforcing the preserved-thinking check (beta header `thinking-binding-controls-2026-08-01`), with values `"error"` and `"drop_block"`.

```json
{"thinking": {"type": "adaptive", "block_binding": {"prefix_mismatch_behavior": "drop_block"}}}
```

A request that sets it never receives `thinking_mismatch_allowed` entries in `input_transformations`. If one appears anyway, the field was stripped en route. The replay script `drop_block_probe.py` always sets the field, so it treats such a turn as not evaluated and the run as inconclusive.